**Q: One of my professors is all hypotheticals and another just grills us on facts. My understanding is that cold-call-prep in the claude-for-legal Law Student plugin adjusts its questions for that. True?**

True. The skill weights its predicted questions to each professor's style, drawing on the notes in your `~/.claude/plugins/config/claude-for-legal/law-student/CLAUDE.md` file. It names three styles:

- A professor known for hypo-heavy calls gets more weight on Application/Hypo questions.
- A policy-heavy professor gets more weight on Policy/Theory.
- A fact-heavy Socratic professor, described as "Socratic 101 Paper Chase style", gets more weight on Facts plus Holding.

For your two classes, that means Application/Hypo weighting for the first professor and Facts plus Holding for the second, provided your notes record those tendencies.